**Handover letter to the next Owner of our Inference hooks settings**

*An illustrative letter within a Claude Enterprise organization.*

You now look after Inference hooks, which pass members' prompts and tool calls to our AI security server for an allow or deny verdict. Configuring them takes `organization:manage`, held only by **Owner** and **Primary owner**.

We currently run the defaults for scope. No role is excluded, so every governed request is inspected. All role scoping sits in **Who is inspected**, behind **Limit by role**. If you turn that switch on, **Inspect** begins at **Everyone except excluded roles**.

Changing exclusions needs identity management permission. Each change reaches the Activity Feed as `rbac_role_permission_added` or `rbac_role_permission_removed`. The feed also records edits to **Inspect** and to the inspected roles.

Should you want to try a policy on one group, turn on **Limit by role** and clear any excluded roles first, since exclusions and selected roles can't coexist. Then set **Inspect** to **Only selected roles** and pick roles in the dialog box. Later adjustments happen in the role selector under **Inspect**. Your own prompts won't test anything in that mode, because members set to **Owner** or **Primary owner** aren't inspected. To end the trial, turn **Limit by role** off and confirm. That wipes every excluded role, turns **Only selected roles** off, and restores inspection for everyone.

One item needs your edit: my name is in **Custom blocked prompt message**. When the server denies a request or a file, the user sees its `deny_reason` (if it sent one), a blank line, and then that text, which can run to 500 characters. With no custom text, a built-in default sends users to their administrators. Switching the appended message off leaves only the `deny_reason`.